**Comparison: what Claude prepares and what the owner decides**

In Anthropic's Claude for small business, Claude drafts and prepares work, while the owner chooses which tools it connects to and how often it asks for approval. The point where the owner steps in differs from task to task.

| Task | What Claude does | What stays with the owner |
|---|---|---|
| Proposals | Claude turns a voice memo and photos from a site visit into a proposal in the owner's format, priced from the last three deals. | The proposal is ready for signature only once the owner approves it. |
| Lead response | Claude can work at all hours, so a 9pm inquiry gets a reply with two real meeting times that land in the CRM (customer relationship management system). | The owner chooses how often Claude asks for approval. |
| A system Claude doesn't connect to yet | Claude can usually build the connection so that other workflows can use the data. | The owner says what the system is and what is needed. Access is read-only to start, and any changes wait for approval. |
| Payroll | Claude sets payroll up. | The owner submits it. |
| Filings | Claude doesn't file anything on the owner's behalf. | Filing is not delegated to Claude. |

The rows show two kinds of control. How often Claude asks for approval is a setting the owner adjusts, as with replies to leads. Payroll submission and filing are stated by Anthropic as limits on what Claude does. A newly built connection begins with Claude able to read data but not to change it without the owner's approval.